Verifying DQL, executing it, generating it from natural language and explaining it in natural language are the four DQL tasks reflected in the tool names of one Claude marketplace plugin. In that order, the tools are `verify_dql`, `execute_dql`, `generate_dql_from_natural_language` and `explain_dql_in_natural_language`. All four belong to the Dynatrace MCP Server, whose listing warns that the package is deprecated and is not maintained any longer.